A "golden answer" is the reference against which an eval compares the model's output. The Claude Cookbook recipe "Building evals" (March 3, 2024) allows it to take two forms. It can be a mandatory exact match, such as the string "2" for the number of legs a human has. It can also be an example of a perfect answer, meant to give a grader a point of comparison on which to base the scoring of Claude's output.